An engineering manager at a logistics startup clones Anthropic's GitHub repository anthropics/oncall-kit and finds a file describing pull requests stuck waiting to merge, with incident numbers her team never had. She wonders whether to edit it or ignore it.

The file, `skills/triage/references/merge-queue.md`, is a worked example of a triage reference for merge-queue problems. Its content is fictional and set in the kit's made-up "webshop-CI" universe, so entries such as INC-104 are not real incidents. It exists to show the structure. The real version is drafted by the Mine phase of the kit's `oncall-setup`, which works from her team's own incident history. If her on-call rotation never handles merge-queue failures, the file itself says what to do: "Delete this file if your on-call doesn't have this failure class."